Prompt caching on Claude Platform is a cost measure. It lowers what a developer pays for repeated tokens, such as tool definitions, on subsequent requests that reuse the cached prefix. It does not shrink the context: cached tool definitions occupy the same number of tokens in the context window as uncached ones.